**Questions and answers: user profiles on the two Google Cloud offerings of Claude**

Claude Models on Google Cloud comes in an Anthropic managed form and a Google managed form. Both support user profiles, which attribute requests to end customers by ID, but the setup differs.

**Which SDK client do I use on the Google managed offering?**
Use the latest version of the client created with `AnthropicVertex`. Go developers use `vertex.WithGoogleAuth()`, Java uses `VertexBackend`, and C# uses `AnthropicVertexClient`. The PHP name is `Anthropic\Vertex\Client`, the Ruby name is `Anthropic::VertexClient`, and Rust has `vertex::Client`.

**Can I create a profile just before a customer's first request?**
For the Google managed offering, do it earlier. A new profile can take a minute or more to arrive there, which makes sign-up the right moment to create it.

**Does the ID travel differently on the two offerings?**
No. Both use the `anthropic-user-profile-id` header, sent by the SDK when you pass the ID in its user profile argument. On the Google managed offering, keep the ID out of the request body.

**Do I have to link anything?**
On the Anthropic managed offering, there is no linking step for profiles that your organization on that platform created. The Google managed offering requires each project that sends IDs to be linked to the organization that creates the profiles.

**How do I offer zero data retention (ZDR) to end customers on the Anthropic managed offering?**
Open the Verification Portal and accept the **Platform Zero Data Retention terms**. Claude Platform on AWS handles end-customer ZDR the same way.